A benchmark number can be genuine and still be "a real figure answering a different question", in the words of the `/pre-meeting` skill in Anthropic's Claude for Financial Advisors plugin. This happens when a portfolio platform supplies an asset-class index return where the household's assigned benchmark was wanted. The test is whether the data links the benchmark to this household or account, as a performance report naming the household's benchmark does. Without that link, Claude either states what the figure is measured against or marks the comparison "— pending assigned benchmark".